**Where to find Anthropic's TypeScript SDK for Foundry**

A developer looking for Anthropic's Foundry package for TypeScript should open the `anthropics/anthropic-sdk-typescript` repository and go to the directory `packages/foundry-sdk`. That directory holds the Anthropic Foundry SDK. Its history of feature releases began on 2025-11-18, when version 0.2.0 introduced the SDK, and continued through later versions such as 1.0.0 on 2026-10-21 and 1.2.0 on 2026-12-09.